**Matching uploaded files to content blocks in the Claude Messages API**

A file uploaded to the Claude Files API is stored under a unique identifier, which the upload response returns as `id`. A Messages API request uses the file by placing that value in a `file_id` field inside a content block, one of the typed pieces that make up the `content` list of a user message. The kind of file decides which block carries it.

PDFs (`application/pdf`) and plain text (`text/plain`) go in a `document` block. Images in JPEG, PNG, GIF or WebP format (`image/jpeg`, `image/png`, `image/gif`, `image/webp`) go in an `image` block. Datasets and other files, whose MIME types vary, go in a `container_upload` block, which hands the file to the code execution tool for data analysis and visualization.

The `document` and `image` blocks share a shape. Each wraps the identifier in a `source` object whose `type` is `file`:

```json
{"type": "document", "source": {"type": "file", "file_id": "file_011CNha8iCJcU1wXNR6q4V8w"}}
```

```json
{"type": "image", "source": {"type": "file", "file_id": "file_011CPMxVD3fHLUhvTqtsQA5w"}}
```

A `document` block can also carry three optional fields next to `source`: a `title`, a `context` string that gives background about the document, and `"citations": {"enabled": true}`, which turns citations on.

The third block is flatter. A `container_upload` block has no `source` object, and its `file_id` sits directly beside `type`:

```json
{"type": "container_upload", "file_id": "file_011CNha8iCJcU1wXNR6q4V8w"}
```